The RULEBOOK.md template in the Claude Code Migration Kit states that translation drafts do not need to compile, and it instructs agents: "Do not run the compiler." The reason given is that the compiler grades everything in Step 4 of the migration. One exception applies. If the target language has a cheap typechecker, such as `tsc` or `go vet`, the team replaces this rule with the "cheap-referee" variant described in Step 4 of the kit's README and in `examples/run1-toml/RULEBOOK.md` §0.